User configuration for a new Claude Code plugin is documented in two places under the plugin-dev workflow: a settings template in the README and an example settings file that serves as documentation. Where hooks or commands need the values, Claude is to implement the settings reading there. The local files are covered by one .gitignore entry:

```
.claude/*.local.md
```

The example file is named `.claude/plugin-name.local.md`, and these steps come from the settings procedure in Phase 5 of `/plugin-dev:create-plugin`.